Two colleagues tell Hana, an identity administrator at a publishing house, that they signed in to a tool from Claude but saw different sign-in pages. She wants to know which route each sign-in took before she rewrites the onboarding guide.

In the activity feed of Anthropic's Compliance API (`GET /v1/compliance/activities`), the `integration_user_connected` activity has a `token_vault_connect_mode` field that says how a token vault credential sign-in was completed:

- "authorization_server" means a sign-in at an authorization server provided by an administrator.
- "mcp_server" means a sign-in at a tool server that the organization has not registered as a connector.

The field is optional and may be null. It exists only on the connection activity: `integration_user_disconnected` has no `token_vault_connect_mode`, so Hana filters for connections.

```
GET /v1/compliance/activities?activity_types[]=integration_user_connected
```